**What's the default if I never mention `injection_location` when adding an env var secret?**

Both locations are enabled. When you create an `environment_variable` credential in a Claude Managed Agents vault (beta) through the API and leave the object out entirely, the secret can be substituted into request headers and into the request body.

The default flips once you include the object. Any field you skip inside it becomes `false`, so `{"header": true}` yields a header-only credential and `{"body": true}` yields a body-only one. If you want to be explicit about having both, send `{"header": true, "body": true}`. These rules apply to creation only, since updates merge field by field. Credentials made in the Claude Console also differ: they enable header injection only unless you turn on body injection in the form.